**Q: I just tightened an agent's policy files in the openshell-policy quickstart. Sessions that are already running pick that up, don't they?**

They do not. In the `openshell-policy` reference in anthropics/claude-quickstarts, a change to a ceiling (the signed limit on an agent's network access) or to a starting policy (`policy.yaml`) reaches new NVIDIA OpenShell sandboxes only. A sandbox that already exists keeps its rules. At its session's next work item it is checked against the ceiling, not against the new starting policy.

So after you narrow either file, stop the sessions that were already running. The `agentpolicy stop` command does this for a session or a wider scope:

```sh
agentpolicy stop --session sesn_... --reason "what happened"     # or --agent, --environment, --profile, --all
```